An administrator whose Linux or macOS server has no working SFTP subsystem can still let users open SSH remote sessions there from Claude Desktop. Four things are needed at minimum, or setup fails. On the server, they are a POSIX shell including `sh` and the standard Unix tools, either `base64` or `openssl` for Base64 decoding, and one of `sha256sum`, `shasum`, or `openssl` for SHA-256. On the user's device, it is Claude Desktop 3.1623.0 or later connecting through the OpenSSH client. The built-in SSH client is not an option here, since it depends on SFTP.